Anjali maintains an open-source side project and has just finished entering secrets and variables in a new repository. She asks whether anything has to exist on the issue tracker itself before the agent is started. For Anthropic's Long-Horizon Coding Agent demo, which is archived and provided as-is for reference, it does: the LEARNINGS.md deployment checklist ends its GitHub setup with three required labels, each with a color.

- `agent-building` is yellow.
- `agent-complete` is green.
- `tests-failed` is red.

She creates all three in the target repository. Two of them come up again right away, because the checklist's first-run check relies on them: `agent-building` should persist beyond 30 seconds, and a flip to `agent-complete` within 7 seconds is the cue to consult the debugging tip in Part 2 of LEARNINGS.md.